**Self-test: structured outputs in the Claude API**

Structured outputs hold Claude's reply (`output_config.format`) or its tool inputs (`strict: true`) to a JSON schema. Answer each item before reading on.

**1. Which of these can't be combined with structured outputs: extended thinking, citations, streaming, message prefilling, token counting, the Batches API?**
Citations and message prefilling are the incompatible ones, and the citations pairing returns a 400. The other four work.

**2. A request to Claude Opus 5.6 uses web search and a JSON schema. Is it rejected?**
No. Web search works with structured outputs on Claude Opus 5.6 and Claude Sonnet 5.6, but citations are absent from the JSON.

**3. Why is the first request with a fresh schema slower than the next?**
It bears a one-time compilation cost. Subsequent requests with that schema use a cache that lasts 24 hours.

**4. True or false: within those 24 hours, Claude Sonnet 5.6 never compiles the schema again.**
False. Claude Sonnet 5.6 and Claude Opus 5.6 can recompile the same JSON output schema on a later request, and frequent compiling can produce a 429 or a 529.

**5. A stream from Claude Opus 5.6 has been silent for 20 seconds. Should the client give up?**
Not on that evidence. Structured outputs stream in larger pieces, and in a long pause 30 seconds can pass between pings, so idle timeouts need slack.

**6. The prompt says a recipe's cooking time may be unknown. What does the schema need?**
It needs to accept `null` for that field, for example `"type": ["string", "null"]`. Every reply that the prompt permits should have a place in the schema.